Some iframes and proxies break cross-origin isolation, the browser state that SharedArrayBuffer-dependent features of a Zoom Meeting SDK Web app rely on. Keeping isolation intact therefore means avoiding embedding the app in contexts of that kind. This advice appears in the partner-built Zoom plugin for Claude, in the anthropics/knowledge-work-plugins repository, within its Meeting SDK Web reference on SharedArrayBuffer and gallery view.